Three Flutter commands rebuild an app after the Zoom Video SDK Android dependencies have been added to its host app module:

```bash
flutter clean
flutter pub get
flutter build apk --debug
```

This rebuild completes the remedy for a build that failed in generated plugin registration with `us.zoom.sdk.ZoomVideoSDKDelegate` missing. The partner-built Zoom plugin for Claude prescribes it in its Flutter guide, under the error name `ZoomVideoSDKDelegate not found`.